Incident logs pasted into a DevOps postmortem generator range from a few lines to enormous dumps. The developer wrote a rough length estimator to shrink the output allowance for big inputs, and its guesses are often off.

The Claude Messages API makes the estimator unnecessary. A request can ask for the maximum possible tokens without knowing the exact input size. If Claude reaches the model's context window limit before `max_tokens`, the response ends with `stop_reason` `model_context_window_exceeded`. That response is still valid but truncated, so the Python code can flag it:

```python
if response.stop_reason == "model_context_window_exceeded":
    note = "Postmortem cut short by the context window"
```

The API can return this value on Claude 4.5 and later models; earlier models need the `model-context-window-exceeded-2025-08-26` beta header. Requests that enable Resumable Messages (beta) follow that feature's steps for this stop reason.